**Rules compared with skills in Claude Code**

Rules, the markdown instruction files in `.claude/rules/`, load into Claude's context either every session or when matching files are opened. Skills behave differently in Claude Code: a skill loads only when you invoke it or when Claude determines that it is relevant to your prompt. Task-specific instructions that don't need to be in context all the time should go in a skill instead of a rule.